Hobby beekeepers talk to a hive-care advisor all season, in one growing conversation. After switching it from Claude Haiku 4.5 to Claude Haiku 5.5, the developer spots two oddities: later turns carry more input tokens than he expected, and the reasoning he saves with each reply is blank.

Both follow from how Claude Haiku 5.5 treats thinking blocks, the Messages API content blocks that hold the model's reasoning.

First, Claude Haiku 5.5 keeps thinking blocks from earlier turns in context, and they add input tokens. Claude Haiku 4.5 keeps only the latest turn's. Thinking block clearing is the feature that removes older blocks.

Second, each Claude Haiku 5.5 block by default has an empty `thinking` field and only a `signature`. To get summarized thinking as on Claude Haiku 4.5, he sends:

```json
{ "thinking": { "type": "adaptive", "display": "summarized" } }
```